Sending no key at all to the Access Transparency transparency log (beta) gets `404`, not `401`, and so does a key of another kind than a Compliance Access Key or Console Admin API key. An expired, deactivated or invalid key is what triggers `401`. A key missing the required scope, `read:compliance_activities`, is refused with `403`. In each case parse the body as JSON, even if the endpoint normally returns text or binary data, because the standard Compliance API error envelope applies throughout.